The owner of a chess-coaching site asks her developer two things about moving the game-analysis feature from Claude Opus 4.6 to Claude Opus 4.7: does the rate go up, and can it ship today?

The rate stayed the same. Anthropic launched Claude Opus 4.7 on April 16, 2026 as its most capable model at that time for complex reasoning and agentic coding, at the same $5 / $25 USD per MTok (million tokens) pricing as Claude Opus 4.6.

Shipping today needs more care, for two reasons. Claude Opus 4.7 included an updated tokenizer, the component that divides text into tokens, so the developer rechecks any token estimates made on Opus 4.6. It also included API breaking changes versus Opus 4.6. The developer therefore reads Anthropic's migration guides before upgrading, compares them with the site's existing requests, and then schedules the switch.